SigV4 signing for Claude in Amazon Bedrock on `bedrock-mantle` demands a Bedrock-specific SDK component, since a standard client with an overridden base URL is limited to bearer tokens. The name to look for changes with the language. Rust developers need `bedrock_mantle::Client`, Ruby developers `Anthropic::BedrockMantleClient`, and PHP developers `MantleClient`. Java uses `BedrockMantleBackend`, a backend set on the client builder. Go calls `bedrock.NewMantleClient()`, and C# constructs `AnthropicBedrockMantleClient`, as in:

```csharp
var client = new AnthropicBedrockMantleClient(new() { AwsRegion = "us-east-1" });
```